**Decision guide: will the Sentry triage quickstart work for your organization?**

The Sentry triage quickstart (`managed-agents/sentry` in anthropics/claude-quickstarts) schedules a Claude Managed Agent that reaches Sentry's hosted MCP server with an OAuth token kept in an Anthropic vault.

**Does the organization enforce SSO or a similar identity policy?** If so, treat it as potentially affected until a manual run proves otherwise, as the README advises. The token comes from the MCP server's own OAuth flow and is bound to the user who approved it, so it carries that user's SSO link, 2FA and membership standing. Such organizations can reject it on every API call. In a test against Sentry's own organization, consent succeeded and all calls then returned HTTP 403, though the exact response depends on how an organization is configured.

**Is the token being rejected?** Look for any of three signs: `mcp_authentication_failed_error` on the session, a 403 from Sentry inside the MCP tool results, or an `invalid` verdict from the `mcp-oauth-validate` probe, which `oauth_setup.py` runs right after it saves the credential.

**If it is rejected, what is needed?**
- *Interactive work:* the Claude Code Sentry plugin path is unaffected, since Claude Code holds that OAuth session itself.
- *Scheduled triage now:* use the quickstart's previous revision, readable with `git show 97c825e:managed-agents/sentry/README.md`. It ran `sentry-cli` in the sandbox against Sentry's REST API, which takes org auth tokens as `Bearer`, and used an `environment_variable` vault credential in place of MCP.
- *The current MCP version:* it cannot serve these organizations until the platform adds an authorization-scheme option to the `static_bearer` credential type, because the vault can send only `Bearer`.